A release manager uses a Claude Code mod that asks "Deploy to production?" in a pane, and pop-up notices keep appearing while he reads the details. For a pane that works as a dialog, one the user answers and then leaves, the mod can pass `holdToasts: true`:

```javascript
await $.ui.open({ id: 'confirm-deploy', focus: true, holdToasts: true })
```

In the terminal, the hold lasts as long as this pane is the one showing. Any toast (a brief notification) raised meanwhile waits and appears once the hold ends.

The hold is broad. It covers the mod's own `$.ui.toast` calls, toasts from other mods, and Claude Code's own short-lived notifications. For that reason the field should stay off any pane meant to remain open, or the user stops seeing those messages.